**Q: I keep seeing a "setup" tool mentioned for MCP Tunnels. Do I install it on my laptop, and what does it do?**

It runs inside the gateway container. MCP Tunnels (private beta) connects Claude to MCP servers in your private network, and the setup binary handles provisioning. With Docker Compose you invoke it like this:

```shell
docker compose run --rm setup <subcommand>
```

On Kubernetes it runs as a Helm hook and a CronJob. The `setup init` subcommand does four jobs: it creates a tunnel through the Tunnels API, generates a certificate authority (CA) and a server certificate, registers the CA, and writes all outputs. A second subcommand, `setup renew-cert`, issues a new server certificate from the stored CA. Revoke the API token used for provisioning once setup completes.